A solo developer with a flight search backend has been explaining it to AI applications in a paragraph of prose: what it does, what to send, what comes back. She wants a structured way to describe it.

On a Model Context Protocol (MCP) server, that description is a tool definition, which the `tools/list` method returns. This example definition has five fields: `name`, `title`, `description`, `inputSchema` for the arguments, and `outputSchema` for the structured result.

```json
{
  "name": "searchFlights",
  "title": "Search Flights",
  "description": "Search for available flights",
  "inputSchema": {
    "type": "object",
    "properties": {
      "origin": { "type": "string", "description": "Departure city" },
      "destination": { "type": "string", "description": "Arrival city" },
      "date": { "type": "string", "format": "date", "description": "Travel date" }
    },
    "required": ["origin", "destination", "date"]
  },
  "outputSchema": {
    "type": "object",
    "properties": {
      "flights": {
        "type": "array",
        "items": {
          "type": "object",
          "properties": {
            "flightNumber": { "type": "string" },
            "priceUsd": { "type": "number" }
          },
          "required": ["flightNumber", "priceUsd"]
        }
      }
    },
    "required": ["flights"]
  }
}
```

Both schemas are written in JSON Schema, which MCP uses for validation.